Daily cost rows from the Usage and Cost Analytics API support a week-over-week check on Claude Enterprise members. Take two weeks of rows, group them by `group.actor.user_id`, and total the most recent 7 days and the prior 7 days for each member. Flag anyone whose recent week exceeds the earlier one by a multiple you choose, for example three. Cost for recent days can still change, and the last day might be partial; setting both query dates 1 day earlier leaves that day out. For flagged members, adjust the cap with `POST /v1/organizations/spend_limits` or contact them.